**Controlling timing and volume of a theme sound layer**

A Claude Code mod builds theme sound for the Claude Desktop app's Code tab out of layers, and each layer's timing and volume have their own field. For continuous playback, set `drone: true`; for a layer heard only occasionally, use `scatter`. Loudness runs on a scale of 0 to 1 and is set by `gain`. The gap between consecutive notes, in seconds, is `step`, so this layer spaces its notes 0.15 seconds apart:

```javascript
{ wave: 'bell', notes: ['C5', 'E5', 'G5'], step: 0.15, gain: 0.3 }
```

Theme sound needs Claude Code v2.1.329 or later.